An analytics vendor on Claude Platform has more than one Anthropic organization. Its client has created a storage bucket, and an engineer suggests attaching it from whichever organization is handy just to see it work, then sorting out the right one later.

The first attach deserves more care. Under Enterprise Frontier Safeguards (EFS), a customer's bucket is tied to the platform company's Anthropic organization from its first successful attach. This holds for Amazon S3 buckets and for Google Cloud Storage buckets alike. The engineer should therefore settle which organization the bucket belongs with before creating the workspace that uses it. During the beta, the vendor also talks to its Anthropic account team before attaching a customer's bucket, because the attach can affect whether Transcripts and Safety Cases arrive in the organization's buckets, including its own.